Beatriz maintains an internal tool built on the Model Context Protocol (MCP). She has spotted odd behavior with possible security impact, but she cannot tell whether it belongs to an SDK or to the specification, and she does not want to file in the wrong place.

The MCP Security Interest Group handles this kind of question in `#security-ig`. Security questions that are not themselves a vulnerability report go there, and that explicitly includes asking which repository to file against. Beatriz can ask where her finding belongs without laying out the vulnerability itself. Once she knows the repository, the actual report goes through a private advisory at `github.com/modelcontextprotocol/<repo>/security/advisories/new`, since `#security-ig` is for questions and a private advisory is the channel for reports.